`CLAUDE_CODE_DISABLE_MOUSE` is an environment variable for Claude Code's fullscreen rendering. A value of `1` disables mouse tracking there, which lets the terminal keep its native copy-on-select behavior. Scrolling from the keyboard is unaffected, so `PgUp` and `PgDn` still work with the variable set.

```bash
export CLAUDE_CODE_DISABLE_MOUSE=1
claude
```